`filters.repMetrics` is a filter of Common Room's `commonroom_query_analytics` tool, used when requesting action counts or rows with `metrics: ["actions"]` or `["records"]`. The roi-attribution skill in the Common Room plugin lists five values for it:

```
contactsResearched
recordsActioned
recordsAddedToSep
tasksMarkedDone
tasksDisqualified
```

It is not used on per-rep count calls, which name their metric directly.